**Worked example: logging a meeting with Zoom Client View events**

A developer has embedded a meeting with Client View, the full-page mode of the Zoom Meeting SDK for Web, and wants console logs of connection state, network quality, speakers and departures. Client View delivers such events through `ZoomMtg.inMeetingServiceListener('eventName', (data) => {...})`.

```javascript
ZoomMtg.inMeetingServiceListener('onMeetingStatus', (data) => {
  console.log('Meeting status:', data.status);
});

ZoomMtg.inMeetingServiceListener('onNetworkQualityChange', (data) => {
  if (data.level <= 1) {
    console.warn('Poor network quality');
  }
});

ZoomMtg.inMeetingServiceListener('onActiveSpeaker', (data) => {
  console.log('Active speaker:', data);
});

ZoomMtg.inMeetingServiceListener('onUserLeave', (data) => {
  console.log('User left:', data);
});
```

A `data.status` of 1 means connecting, 2 connected, 3 disconnected and 4 reconnecting. The network event carries `{level, userId, type: 'uplink'}` on a scale of 0 to 5; the warning fires for 0 and 1, which are bad, and stays quiet for 2 (normal) and 3 to 5 (good). The speaker event hands over an array of `{userId, userName}` objects.

Suppose a departure arrives with `data.reasonCode` 6. That is KICK_OUT_FROM_MEETING, whereas 7 would be KICK_OUT_FROM_WAITING_ROOM. Voluntary exits use 2 (SELF_LEAVE_FROM_IN_MEETING), 3 (SELF_LEAVE_FROM_WAITING_ROOM) and 4 (SELF_LEAVE_FROM_WAITING_FOR_HOST_START). The rest are 0 OTHER, 1 HOST_ENDED_MEETING, 5 MEETING_TRANSFER and 8 LEAVE_FROM_DISCLAIMER.

The same call extends the log with other names listed by the zoom-meeting-sdk-web skill of the partner-built Zoom plugin in Anthropic's knowledge-work-plugins repository: `onUserJoin`, `onUserUpdate`, `onUserIsInWaitingRoom`, `onReceiveChatMsg`, `onRecordingChange`, `onShareContentChange`, `onJoinSpeed` (join metrics suited to performance monitoring dashboards) and `onRoomStatusChange`, whose breakout room status is 2 for InProgress, 3 for Closing and 4 for Closed.